**Q: Are the Claude SDK's TypeScript types broken? Grabbing `.text` off the first content item won't compile, and I'm tempted to cast it away.**

The types are working as designed. In the Claude API TypeScript SDK, `response.content` is typed as `ContentBlock[]`, a discriminated union: each element is one of several block shapes, told apart by its `.type` field. Until you check that field, the compiler doesn't know the block is a text block, so `response.content[0].text` produces an error. Testing `.type` narrows the union and makes `.text` accessible, so no cast is needed.

```typescript
const first = response.content[0];
if (first.type === "text") {
  console.log(first.text);
}
```

The same check works inside a `for...of` loop over `response.content` when you want every text block.